When a Smart Report, an aggregate analysis of Claude usage, is limited to certain departments or cost centers, the Compliance API feed (`GET /v1/compliance/activities`) shows this on the `claude_insights_report_triggered` activity. The attribute, "department" or "cost_center", appears in `scope_attribute`, and the chosen values appear in `scope_attribute_values` exactly as the customer's directory carries them. Without attribute scoping, the first is unset and the second is an empty array. A report limited to directory groups names them in `scim_group_ids`, an array that stays empty for a whole-organization report.